**Question: I ran `npm start` in the copilot-kit-ag-ui demo and assumed it would serve the web page by itself. Doesn't it?**

Only if the web app has already been built. The server in the copilot-kit-ag-ui demo, from Anthropic's claude-quickstarts repository, turns on static file serving only when the `web/dist` directory exists. Without that directory, static serving stays off. The demo's Claude Code skill `verify` flags this as a gotcha and says to build before probing a server started with `npm start`, so the order is:

```sh
npm run build
npm start
```

Booting also needs an agent identity, from `claude-lock.json` or the three `ANTHROPIC_*` ID variables. With the build in place, `GET /` returns `web/dist/index.html`.